**Large files coming down from the server**

Dmitri supports a video-processing team whose project folders on the server hold very large generated files. People work there with Claude from laptops with small disks, and he has been asking them by email to go easy on downloading files.

The team uses SSH remote sessions in Claude Desktop on third-party (3P), which require version 1.40609.0 or later. In such a session, the interface stays in Claude Desktop on the device, while the Claude Code engine reads files, edits them, and runs commands on the host. Users work on the code without copying it to their device.

For Dmitri's concern, the setting is `remoteFileDownloads`, which limits file downloads for SSH remote sessions. It does a different job from `sshHostAllowlist`, whose value decides which hosts users can connect to.